**Switching on a skill as a Claude app user**

Code Execution and File Creation must be enabled for skills, the repeatable workflows that Claude can be taught, to work. With that condition met, a person using the Claude apps looks through the skills directory of partner-built skills and turns on the ones they want. As Anthropic laid out on December 18, 2025, the place to do so is Settings > Capabilities > Skills.